Enterprise Managed Auth, which lets Claude connect Team and Enterprise plan users to a connector without individual OAuth consent, has prerequisites for the connector's MCP server. The server must implement MCP authorization, including Protected Resource Metadata discovery. It must also meet Claude's authentication requirements. Both should be in place before the developer adds Enterprise Managed Auth.